Sign-in and server API key are the two credentials for creating a scheduled deployment, an agent started at set times, on a self-hosted Claude Managed Agents server. A deployment made with a person's sign-in runs as that person and holds the default access of the `user` role, and this limit applies to administrators too. A deployment made with the server API key gives its runs an administrator's access.